**Referring to the session's starting directory from a plugin**

A Claude Code plugin's hook or MCP server may need the folder where the user began the session, as opposed to the folder where the plugin is installed or keeps its data. One variable covers that case, with the qualification that it is usually, not always, the starting directory. Claude Code exports it to hook, MCP and LSP processes under the name `CLAUDE_PROJECT_DIR`, and configurations write it like this:

```text
${CLAUDE_PROJECT_DIR}
```